**Q: I just took over admin work for our Anthropic organization, and I'd much rather script things than click around. Can the `ant` CLI handle Connectors or the IP allowlist?**

It can handle both, starting with version 2.18.0 of Anthropic's `ant` CLI, released on 2026-12-09. That version added Connectors, Connector Requests and Connector Request Blocks to the Admin API. It also added support for the IP allowlist, with two operations: reading the list and replacing it. On the authentication side, 2.18.0 began saving the account ID with the login. If your installed CLI is older than 2.18.0, upgrade before you write these scripts.